Because models improve faster than protocols evolve, a permanent workaround for a probably temporary model limitation leaves complexity behind after the limitation is gone. The Model Context Protocol (MCP) avoids such structure, though it still takes present conditions seriously and regards optional context as free when weaker models rely on it and stronger models ignore it. This design principle is called "capability over compensation."